The effort parameter controls thinking depth on Claude Fable 5.2, a model on which adaptive thinking is always on. Its default level for Claude Fable 5.2 is `high`. At `high` and above, Claude Fable 5.2 thinks before almost every reply. If easy requests take too long or cost too much, use a lower effort level for those turns.